`/status` is the Claude Code command to run on a `Request rejected (429)` error, which means your API provider, gateway, or proxy is limiting requests. Use it to confirm that the active credential is the one you expect. The check matters because a stray `ANTHROPIC_API_KEY` in your environment can route requests through a low-tier key instead of your subscription.